**Andrew Baker on Capitec's AI work: three annotated quotations**

Andrew Baker is Group CIO at Capitec, a South African bank that adopted Claude across its business. These remarks appear in the Claude customer case study on Capitec.

**"The engineering challenge was easier than the human challenge."**
Baker was speaking about internet banking, a second digital channel for an app-first bank, which Capitec resolved to fix every year without ever finding the people. It became one of the bank's six AI experiments, with one condition attached: a lone engineer would do the rebuild with Claude Code, so that Capitec could see what one person and a coding agent could achieve together. Once the build had reached staff pilot, six engineers hardened it for release in November 2026. Baker explained the human difficulty this way: "We weren't braced for the fact it was going to be successful."

**"Let's either be accurate or say nothing."**
This is the rule behind Capitec Pulse, the system that works out why a client is calling before anyone answers. When it cannot anticipate the problem, it stays quiet. The picture it forms of the caller's problem lives in memory and is destroyed the moment the call ends.

**"Half the problem of an organization is context transfer."**
Here the subject was how an idea gets from the person who has it to the engineer who builds it. Baker said the bank now leads with AI-driven prototypes in place of complex business requirements documents. Marketing turns up with a prototype made in five hours with Claude, and HR presented its performance insights idea to him as a working heat map.